**Preventing duplicate turns after adding retries or a second surface**

Adding retries or another chat surface to Anthropic's Chat SDK × Managed Agents quickstart raises a risk: one message ID delivered more than once could launch a separate research turn per delivery. The browser client `useChat` does not trigger this, since it sends every message a single time. The weakness is that the Chat SDK's dedup record is held separately by each instance in `createMemoryState()`. Switching to `createRedisState()` resolves it.